Determining how similar a user's question is to each chunk of a document can be done mathematically once both have been turned into numbers that capture their meaning. That comparison is how a retrieval-augmented generation (RAG) pipeline picks out the most relevant chunks for Claude's prompt. It works even though the individual numbers aren't interpretable to people. The numerical representations being compared are called text embeddings.